An inventory app lets Claude update stock records through tools, driven by a hand-written streaming loop in Python. While reviewing logs, the developer finds a response that ended with an unfamiliar `stop_reason`, `"schema_enforcement_failed"`, and wonders whether to act on whatever content came back.

`stop_reason` is the field on a Claude API response that says why the turn ended. The value `"schema_enforcement_failed"` means the output never matched the schema. A manual streaming tool loop responds by raising an error and running no tools for that turn:

```python
# response comes from stream.get_final_message()
if response.stop_reason == "schema_enforcement_failed":
    raise RuntimeError("output never matched the schema")

tool_uses = [b for b in response.content if b.type == "tool_use"]
```

Placing the check ahead of the line that gathers `tool_use` blocks means no stock update can be attempted from that response. The failure also reaches the caller, where a quiet loop exit would have hidden it.